`otlpResourceAttributes` is a Claude Desktop managed configuration key whose accepted values widened in v20.10192.0, released 2026-12-29. After that change, an attribute's value could be a number, `true`, or `false`, written without quotes. An administrator configuring Claude Desktop at that version no longer had to wrap those three kinds of values in quotation marks.